**I've sorted out the header of my SKILL.md, but I'm staring at an empty body. What should the instructions underneath actually contain?**

Anthropic's example-skill template, found in example-plugin in the claude-plugins-official repository, gives five content guidelines for a Claude Code plugin skill:

1. **Clear purpose**: state what the skill helps with.
2. **When to use**: define the activation conditions.
3. **Structured guidance**: organize the information logically.
4. **Actionable instructions**: provide concrete steps.
5. **Examples**: include practical examples when they are helpful.

The last guideline carries a condition, since examples are advised where they help. The template itself opens by saying that it demonstrates the structure and format for plugin skills and includes a heading called "When This Skill Applies."